**`predefined_agents` and `inline_agents` appear twice**

`predefined_agents` and `inline_agents` are each set once under `subagents` and once under `workflows` in a Claude Managed Agents (beta) `multiagent_20261001` block. The first pair concerns threads, the context-isolated event streams in which subagents run. The second pair concerns workflow runs. Putting a cheap worker's ID in both lists, with `"inline_agents": {"type": "disabled"}` in both places, sends the reading to that worker on either path. Below, `worker` is a Claude Haiku 5.5 agent already created through the Python SDK.

```python
multiagent = {"type": "multiagent_20261001",
              "subagents": {"type": "enabled", "predefined_agents": [worker.id, {"type": "self"}],
                            "inline_agents": {"type": "disabled"}},
              "workflows": {"type": "enabled", "predefined_agents": [worker.id],
                            "inline_agents": {"type": "disabled"}}}
```